`product`, `rbac_group_id`, `rbac_group_name` and `user_id` are optional row fields in responses from the Claude API's Get Artifact Activity endpoint (`GET /v1/organizations/analytics/artifacts`). The example response displays all four, but they are conditional. `product`, `rbac_group_id` and `user_id` are each present only when the request listed that dimension in `group_by[]`. `rbac_group_name`, the RBAC group's display name, accompanies `rbac_group_id` when name resolution is available. It is null if the group was deleted or the name could not be resolved, so `rbac_group_id` is the stable key.